**GCP workload identity IAP** is the claude.ai credential type for a secrets file entry with `identity: gcp_id_token` on Claude Code's self-hosted Agent Proxy. In its **Audience** field, enter the audience that your service expects, or leave the field empty to use the first host's URL. Every host gets this one audience. The entry's `audiences` field names the only audiences that a token for each allowed host may be for, so list the audience there for each host whose URL differs from it, and for each host that already has audiences listed.